**Keeping rumor sites out of research**

A film-trivia game uses an agent to verify answers online, and gossip sites keep appearing among its search results. The agent's sandbox has open internet access, and a second deployment runs on the studio's own machines, so neither setup filters anything.

That matches how Claude Managed Agents (beta, header `managed-agents-2026-04-01`) works. An environment defines the agent's sandbox, and two kinds place no limit on the `web_search` and `web_fetch` tools: cloud environments with `unrestricted` networking, and self-hosted environments. A cloud environment with `limited` networking is different, because its `allowed_hosts` list applies to both tools.

To restrict the tools further, the developer configures them on the agent. Each tool has an entry in the agent toolset, and that entry accepts `allowed_domains` or `blocked_domains`. The trivia game can put the gossip sites in `blocked_domains`, or name its trusted references in `allowed_domains`.